Hana, a data analyst working through a Python notebook on tool use with Claude and Amazon Bedrock, keeps confusing two functions whose names differ by one letter. She wants to know which one gathers the tool requests and which one executes a single function.

In the notebook of the Claude Academy course "Claude with Amazon Bedrock", the plural one, `run_tools`, is defined after `run_tool` and collects the `toolUse` parts. The singular one, `run_tool(tool_name, tool_input)`, is the routing function. It matches one tool name and calls the matching function:

```python
if tool_name == "get_current_datetime":
    return get_current_datetime(**tool_input)
```

When Hana adds a tool such as `set_reminder`, the course has her add a branch in `run_tool` and put the tool's JSON schema in the tools array inside `run_conversation`.